# Student-Facing Wording in k12-check-for-understanding: Preferred and Avoided

The `k12-check-for-understanding` skill in Anthropic's anthropics/k12-teacher-skills repository instructs Claude to hold every string a student reads in a math check to the grade's reading level. That covers stems (question text), choices, directions and a figure's `<title>`/`<desc>`. Above-grade wording puts a second question inside the first, and a student can then pick a wrong choice that reports a misconception they don't have.

| Preferred | Avoided | Reason |
|---|---|---|
| "split into 4 equal parts" | "partitioned into fourths" | The grade already has these words. |
| "find" | "determine" | The grade already has this word. |
| "4 groups of 3 dots each" | "dice" | A figure states in words what it shows. |
| "Which expression shows the number of groups times the size of each group?" | "Which expression matches the picture?" | Factor order is a convention a picture cannot carry, so the stem must say it. |

Terms that the grade's instruction teaches are kept, so *numerator*, *denominator* and *equal parts* belong in a grade 3 item. Standards are worded for adults, so the teacher's meta block quotes the standard verbatim while the item restates the idea in the students' words.

Each sentence carries one idea, puts the actor first, uses the present tense and avoids idioms. Length depends on the grade band, and a sentence past its band is split.

| Grades | Sentence length |
|---|---|
| K–2 | about 8 words |
| 3–5 | about 12 words, at most one subordinate clause |
| 6–8 | about 15 words |
| 9–12 | set by the mathematics |

Numbers are bounded too, staying in the range the standard and grade expect. Above it a conceptual check becomes "an arithmetic obstacle course," and below it a student can just count.